On call for a telescope-scheduling agent, an engineer needs to do two things from a terminal: send requests to the team's own agent server and set up a new environment. She assumes that each command-line tool has its own login and goes looking for two extra secrets.

A self-hosted Claude Managed Agents deployment uses one credential for both tools. The `ant` CLI, which works with your server because it has the same API as the hosted service, holds the server API key. The admin CLI, `cma-server-admin`, which creates environments and their environment keys, holds the server API key as well. It is the same credential that your applications use for requests to your server, and setup generates it. The admin CLI runs on Linux (x86-64 and Arm) and on macOS on Apple silicon, so her machine must be one of those for the environment task.